# Commit log: an event-booking assistant on the Claude API gains a memory

**Commit 1: declare the browser use toolset.**

The assistant reserves venues and caterers through vendors' websites, and all of that work takes place inside webpages.

```json
{
  "tools": [{ "type": "browser_toolset_20260801" }]
}
```

The entry has no `name` field. This single line brings in the toolset's member tools, the page-aware operations such as `find`, `read_page`, `get_page_text` and `form_input`. Should we want a variant that never fills in fields this way, individual member tools can be turned off through the entry's `configs` field.

**Commit 2: add the memory tool.**

Planning an event takes several conversations spread over weeks. On Monday the organizer picked a venue and ruled out two caterers, and by Thursday's new conversation those decisions were gone. The memory tool persists state across conversations, which is the same need as a project assistant tracking last week's decisions or a support agent recalling a customer's earlier issues.

```json
{
  "tools": [
    { "type": "browser_toolset_20260801" },
    { "type": "memory_20250818", "name": "memory" }
  ]
}
```

Memory goes into the existing array beside the browser entry, and it does carry a `name`.

**Reviewer's question on commit 2: will browsing work differently now?**

It will not. Memory is orthogonal to the other tools and does not change their behavior, which is why it can be combined with any of them. What it contributes is a place for Claude to write down facts, such as the chosen venue, and read them back later. Without that place, such facts would be lost when the context window resets.